The last entry in the Zoom plugin's iOS troubleshooting guide for the Video SDK is "Build/runtime binary issues". The guide is a file in Anthropic's knowledge-work-plugins GitHub repository, and this entry addresses binary problems that show up when a Zoom Video SDK iOS app is built or run. It tells the developer to confirm the setup for framework embedding and signing. After that, it says to reconcile the architecture slices and the deployment target requirements.